**`!` commands and `$ARGUMENTS` in skills included by Code Review**

`!` commands, which inject content into a skill, aren't run when Claude Code's Code Review includes that skill's `SKILL.md` from the root `REVIEW.md`. The whole line or block that holds the command is replaced with a placeholder. `$ARGUMENTS` and other substitutions are left exactly as written. For a review to use the guidance, write out what each `!` command would supply and replace substitutions with fixed text. These edits also change how the skill works in Claude Code.